# Specification: the function that builds the next `user` message

This specification describes `build_user_message`, a helper in our application for the Claude Messages API with async tools. Its inputs are the last response, any late results (results for earlier async calls), and queued user text. It runs after a response whose `stop_reason` is `tool_use`.

**R1. One message.** Every `tool_use` block in the response is answered in a single `user` message, including when the response also has an unfinished server tool or MCP connector call. A call's first result may be a running result, which reports that the call is still in progress. Late results of earlier calls may be added.

**R2. Wait calls.** If a server tool or MCP connector call is unfinished, the function must not hold Claude's call to the wait tool.

**R3. Calls from Claude's code.** Under programmatic tool calling, a `tool_use` block whose `caller` field names code execution gets a final result, never a running one, because such calls can't be async. A late result for a different call may share the message.

**R4. User text.** While a server tool call, an MCP connector call, or a run of Claude's code is unfinished, the message contains `tool_result` blocks and nothing else. Queued text is retained until a response leaves none of them unfinished.

**R5. Order on a message thread.** In a continue request (any thread request after the create request), a late result goes in the first message and precedes any text there. Another position can cause a 404 error or the `unexpected tool_use_id` error.